**The List Skills endpoint of the Claude API**

An application that needs to know which skills it can see asks the Claude API with `GET /v1/skills`. This method, called List Skills, belongs to the beta part of the Claude API reference. It delivers its results one page at a time.

Three query parameters shape the request, and all of them are optional. `limit` sets the page size, `page` carries a pagination token that selects a particular page, and `source` narrows the results by who created each skill. Three headers are also accepted, and each is marked optional: `anthropic-version` (a string), `anthropic-beta` (an array of AnthropicBeta values) and `anthropic-workspace-id` (a string).

The response is an object with two fields. `data` is an array of `BetaSkill` objects, one per skill. `next_page` is either a string token for fetching the following page or `null`. An example 200 response looks like this:

```json
{
  "data": [
    {
      "id": "skill_01JAbcdefghijklmnopqrstuvw",
      "created_at": "2024-10-30T23:58:27.427722Z",
      "display_name": "display_name",
      "latest_version_id": "latest_version_id",
      "source": {
        "type": "custom"
      },
      "type": "skill",
      "updated_at": "2024-10-30T23:58:27.427722Z"
    }
  ],
  "next_page": "next_page"
}
```

The example skill has seven fields: `id`, `created_at`, `display_name`, `latest_version_id`, `source`, `type` and `updated_at`. The `type` value is `"skill"`. The name `source` appears in two roles. In the request it is a plain string in the query. In the example response it is an object, `{"type": "custom"}`, so code that reads it has to look inside for the `type` key.